**Fewer tabs, smaller steps**

Shutting tabs that aren't needed gives resources back to the browser. Splitting a complicated job into a series of smaller steps is the other adjustment a user can make. Anyone who runs into poor performance while Claude works in their browser can try both, as these are the recommended measures for performance problems with the Claude in Chrome extension.